**Q: I'm new to Claude Managed Agents. The agent asked my PHP app to run one of my own tools, and I ran it. How do I hand the output back?**

Send the session a `user.custom_tool_result` event. The agent's request arrived as an `agent.custom_tool_use` event, and your reply points at it by putting that event's ID in `customToolUseID`. The output goes in `content` as a text block. In PHP SDK 1.0.0+ (beta namespace):

```php
// $event is the agent.custom_tool_use event
$client->beta->sessions->events->send(
    $session->id,
    events: [
        [
            'type' => 'user.custom_tool_result',
            'customToolUseID' => $event->id,
            'content' => [['type' => 'text', 'text' => 'All 42 tests passed.']],
        ],
    ],
);
```

In future, check the event's `evaluated_permission` before running anything: confirm an `ask` first, and never run or answer a `deny`.